**Running browser work at a set time**

Suppose a Claude in Chrome user wants Claude to check a website on a recurring schedule. The tool for timed work is scheduled tasks in Claude. Because this job involves Chrome, it has to be created in the Claude Desktop app, and it executes while that machine is awake with Claude Desktop open. The option that must be switched on during setup is named "Require this computer."